A website-builder product generates landing pages with Claude Sonnet 4.6 and is moving to Claude Sonnet 5. A premium tier uses Claude Opus 4.8 to coordinate helper agents. The developer hopes one review checklist can serve both tiers.

The two Claude Platform guides overlap closely in topics. "Prompting Claude Sonnet 5" covers differences from Claude Sonnet 4.6 in five areas:

- response length
- effort and thinking-depth calibration
- tool use triggering
- literal instruction following
- design and frontend defaults

"Prompting Claude Opus 4.8" covers those same five topics and adds subagent control, which is relevant to the helper agents in the premium tier.

One checklist of headings can work, with design and frontend defaults a priority for landing pages. The developer still reads each model's guide separately, because a technique that names a model was measured on that model and needs testing against his own evaluations before use on another.